**Giving a Managed Agents session an advisor**

Developers who know the beta advisor tool from Claude API message requests might look for a tool definition when they want an advising model in a Claude Managed Agents session. Managed Agents supports an advisor, but no tool definition is involved. The setting lives on the agent: inside its `multiagent` block, add a member named `advisor` whose value is `{"type": "enabled", "model": ...}`, with the advisor's model filled in.